**Q: How does Claude Approvals decide which changes to sign off on?**

Your team decides, by writing an approval policy. Claude Approvals, an agent in Anthropic's Claude Ship, applies a policy that the team writes as a file in the repository, and it is designed to approve only the changes that this policy allows. A change that falls outside what the file permits is one the agent is designed not to approve. This distinguishes it from PR Steward, the other new Claude Ship agent, which works on failing checks, merge conflicts and review feedback and is designed not to approve pull requests at all. Both agents were announced in public beta on November 23, 2026.